**Trying two follow-ups from the same reply**

A developer who wants to compare two different next messages can't send both as continuations of one response on a Claude message thread (beta). Once the first has continued that `id`, the second gets a 400. From there, the client moves on using the thread's most recent response `id`, or, when that response never reached it, resends the whole conversation in a new create request (a replay). The error's code is `thread_already_continued`.